**How to fill a gap in a deck's argument with Claude for PowerPoint**

Suppose a fintech assessment deck mentions AI on several slides but has no slide that pulls those ideas together. The manual fix is to open a browser, draft some text, and format a new slide by hand. A common workflow in Claude for PowerPoint replaces those steps: you describe what is missing and Claude fills it in.

1. **Describe the missing slide.** Tell Claude to add a new slide that brings the deck's AI ideas together.
2. **End the request by telling Claude to ask questions as needed.** With that sentence, Claude does not generate the slide immediately. It reads the existing content, considers what is missing, and asks clarifying questions first.
3. **Answer the questions.** For the fintech deck, these might be which AI-native players to feature, or how technical the slide should be relative to the rest of the deck. Claude then generates the slide with your answers already factored in.
4. **Review the result.** In this example Claude pulls growth data from the existing slides and organizes the application areas into a structured format. Fonts, colors, and spacing match the rest of the deck.
5. **Adjust the slide if it needs more evidence.** Select it and say, "Add a data point about how AI is reducing fraud losses for neobanks specifically." Claude puts the new bullet in the correct text box, matches the existing formatting, and touches nothing else. It also tells you where it sourced the additional data.